# Claude Managed Agents: five symptoms and their fixes

These cases come from the CMA API reference in Anthropic's launch-your-agent skill, which notes that the live docs win if a call fails on a field name.

**404 when downloading an output file.** Agents write to `/mnt/session/outputs/`, and those files receive a new `file_id` when the run settles. An ID captured mid-run can therefore fail on `/content`. Wait until the session's `status` is `idle`, list again, and use the fresh ID.

**400 on a memory-store call.** The docs' examples for `/v1/memory_stores` send `anthropic-beta: agent-memory-2026-07-22` in place of `managed-agents-2026-04-01`, and a call with both values returns 400. Replace the value rather than appending it. The SDKs and `ant` handle this automatically. Attaching a store is a session call and stays on `managed-agents-2026-04-01`.

**405 on a manual deployment run.** A curl with no body defaults to GET. State the method, where `$BASE` is `https://api.anthropic.com/v1` and `H` holds the request headers:

```bash
curl -X POST -d '{}' "$BASE/deployments/$DEPLOYMENT_ID/run?beta=true" "${H[@]}"
```

This creates a session immediately. Past runs are at `GET /v1/deployment_runs?deployment_id=...&has_error=true`.

**A vault credential that doesn't match its MCP server.** The credential's `mcp_server_url` must point at the same server as the agent's `mcp_servers[].url`. Normalization ignores host case, a default port and a trailing slash, but not a different path, subdomain or non-default port. `…/sse` and `…/mcp` will not match.

**A session idle with `stop_reason: budget_reached`.** The session hit its spending cap. Send `POST /v1/sessions/$SESSION_ID` with a higher `max_list_cost` to resume it, or send `{"budget": null}` to remove the cap, which is a one-way change.